**The Desktop app as a way to run Claude Code**

The Claude Desktop app lets a person use Claude Code without the terminal. It is the option for anyone who prefers a graphical interface to typing commands. Downloads are offered for three platforms: macOS, Windows and Linux. The alternative is to install Claude Code by running an install command in a terminal and then start it there with `claude`.